**Running a memory-enabled worker on Windows**

*Our build machines are Windows servers. Can I run the self-hosted Claude Managed Agents worker on one and have it mount memory stores?*

No, Windows hosts are unsupported for this. Memory stores in self-hosted sandboxes, a beta feature of Claude Managed Agents, need a POSIX filesystem. The reason is specific: whenever the worker opens memory files, it depends on the `O_NOFOLLOW` flag, and that requirement rules out Windows. Run the worker (the process that downloads stores into the sandbox and syncs changes back) on a host with a POSIX filesystem instead, and give it a writable `/mnt/memory` directory.